`claude plugin enable` in Claude Code turns on more than the named plugin: when that plugin declares dependencies, Claude Code enables them as well. Two dependency problems that make the command fail are a missing install and a policy block. If a dependency is not installed, the output gives the `claude plugin install` command for each missing one. If the organization's plugin policy blocks a dependency, the output names the blocked dependency.

```bash
claude plugin enable formatter
```